Cards and their invoices account for five tool names on a Claude marketplace listing. Two of the names end in `_get`: `cards_invoice_get` and `cards_invoice_summary_get`. Three end in `_list`: `cards_list`, `cards_invoices_list` and `cards_invoice_transactions_list`. Only `cards_invoices_list` spells "invoices" in the plural. The plugin that lists this group of five card tools is the PicPay plugin.